**Q: I set a default limit of $100 for linked apps in the Claude Console. We have three apps linked, so they share that $100, correct?**

No. In linked billing (beta), the default limit on the Linked platforms page applies to each app separately, so each of your three apps gets its own $100 monthly limit. Console calls this limit a spend cap.

To treat one app differently, open its page under Linked platforms and set a limit there, which replaces the default for that app.

Your organization's own monthly limit, found under Spend limits, still applies as well. Requests are refused as soon as either the app's limit or the organization's limit is reached.